Retrieval Augmented Generation (RAG) addresses one specific problem: getting the right information out of a very large document and into Claude's prompt, so that Claude can answer a particular question effectively. With a massive financial report, for instance, a user might ask "What risk factors does this company have?" RAG is the technique for getting the material that answers that question in front of Claude.